While working through the Chief of Staff breakout in Anthropic's agent-sdk-workshop repository, Fatima, an IT administrator, asks the agent for an email to the board and gets a draft addressed straight to a board member. She wants the agent to respect a rule about who such messages pass through, without refusing the job.

The breakout suggests adding guardrails, meaning rules that limit what the agent does, to the system prompt in `config.py`. Its example reads:

```text
Never draft an email to a board member directly — all board comms go through the GC's assistant. If asked to email the board, draft it but flag the routing.
```

The rule includes its own handling for the request: the agent still writes the draft, but points out the routing through the GC's assistant. Fatima adds it, reruns `./workshop breakout chief-of-staff`, and repeats her request.